After a long livestream about home brewing, Kwame wants the highlights on short-video apps with captions. His co-host has a related question about their other show, which has no video at all.

Both cases fall under create-clips, part of the Descript plugin for Claude. The plugin's Claude marketplace listing says it clips the best moments of a long podcast, interview, or livestream into captioned TikToks, Reels, and YouTube Shorts. For audio-only podcasts it makes audiograms. So Kwame's livestream becomes captioned short videos, and the co-host's audio show becomes audiograms. The listing says to use create-clips when someone says "clip this episode", which gives Kwame a plain phrase to type in Claude, where Descript, a video and podcast editor, takes its direction.